Students using a history-homework helper can quote an earlier answer, source references included, in their next question. The developer implemented this by copying the earlier `text` block, along with its filled `citations` array, into the student's new message. Once the app moved to Claude API version `2026-10-21`, quoting an answer began producing 400 errors.

That version of the Messages API rejects a `text` block with a non-empty `citations` array when it appears in a `user` message. The rule covers two placements: the block sitting directly in the `user` message, and the block nested inside a `search_result` block within it. Wrapping the quoted text in a `search_result` therefore does not avoid the error.

The developer updates the quoting code to strip the citation entries from each copied `text` block before it goes into a `user` message, and applies the same cleanup to text inside `search_result` blocks.